**Worked example: counting cells in a Claude model × effort search**

Suppose a team wants to cut the cost of a Claude-powered app and has an eval to measure quality. For illustration, it considers three model tiers and three effort notches. Each pairing of tier and effort is a cell that costs an eval run.

A full grid needs tiers × notches cells: 3 × 3 = 9. A staircase walk starts at the top-left corner, the strongest tier at low effort, and moves monotonically along the boundary of the cells that meet a pre-registered quality floor. It needs roughly tiers + notches cells: about 3 + 3 = 6. What it leaves out is the expensive corner.

The dollar saving can be small. One measured program's full grid cost about $20 all-in, so on a cheap eval the walk's main value is discipline that can be registered in advance.

Skipping cells is justified by two regularities. Within one tier, cost rose with effort in every measured row, although cost bands of different tiers can overlap. At fixed effort, quality rose with tier in every measured pair. If the second fails for this app, the walk mis-prunes, and a registered confirm run exists partly to catch that.

The team may find that the top tier's low-effort cell wins. That outcome is frequent, because a stronger model tends to finish the same task in fewer tokens and can lead on both cost and score. Only the direction of that effect has been measured, and its size varies. The pattern comes from list prices and ordinary-sized tasks and differs by benchmark, so the team accepts it only once its own eval shows it.